Lucia, the platform administrator at a logistics firm, is asked to have agent notifications pushed to the team's server. She expects to add setup code to the deploy script, and she wonders where the server gets the key for checking that incoming requests are genuine. For Claude Managed Agents, webhook registration is a one-time step in the Console, under Settings → Webhooks. There she registers for events such as `session.status_idled`, which signals that an agent is done or waiting on a tool result, and `session.budget_reached`, for sessions that run with a budget.

Registration issues a signing secret that begins with `whsec_`. It is shown only once, at creation, so Lucia should copy it right then and store it in the firm's secrets manager. The webhook handler loads it from there and uses it to verify the signature on each request.